**Q: From memory, the Claude Go module is `github.com/anthropics/anthropic-sdk-go`, nothing after it. Still right?**

The path has a `/v2` suffix. The Claude API Go SDK's module is `github.com/anthropics/anthropic-sdk-go/v2`, and you install it like this:

```bash
go get github.com/anthropics/anthropic-sdk-go/v2
```

The same suffix appears in your imports. Although the path ends in `v2`, the package name you type in code is `anthropic`, as in `anthropic.NewClient()`. Client options such as `option.WithAPIKey` and `option.WithHeader` come from a separate `option` package beneath that path:

```go
import (
    "github.com/anthropics/anthropic-sdk-go/v2"
    "github.com/anthropics/anthropic-sdk-go/v2/option"
)
```